`/brief`, the Legal plugin's skill for Claude Cowork, can be run on demand when a specific question arrives. The skill, once set up, already knows where the team's reviews live, so the prompt carries nothing except the question:

```
/brief does [the new request] change our conclusion on [the prior review]?
```

The reply is a cited answer that comes back in minutes.